**Briefing: GitHub account limits in Claude Code on the web (December 1, 2026)**

**What was announced.** On December 1, 2026, Anthropic published a changelog entry titled "Owners can now limit linked GitHub accounts in Claude Code on the web." It introduced an organization setting that controls which GitHub accounts can be linked to a Claude organization.

**Who holds the control.** The choice belongs to Owners on Team and Enterprise plans. Anthropic filed the entry under the Web surface, the "IT and admins" department, and the Team and Enterprise account types.

**What it covers.** Two kinds of GitHub account fall under the setting: GitHub organizations and personal accounts. The word "organization" appears on both sides of the link. The Claude organization is where the Owner makes the choice, and the GitHub organizations are among the accounts that the Owner chooses from. Only the accounts that the Owner allows get linked for Claude Code on the web.

**Default state.** The setting is off by default, so the announcement alone did not put a limit in place for any Team or Enterprise organization. An Owner who wants the limit has to switch it on.

**Where to find it.** The setting is turned on under Organization settings > Git providers. For further detail, Anthropic refers readers to the Claude Code release notes.